**I thought hitting the token limit would only shorten Claude's prose. Can it break a tool call's arguments too?**

Yes. If a streamed Claude API response finishes with the stop reason `max_tokens`, the cutoff can fall in the middle of a tool parameter. With fine-grained tool streaming (the unbuffered, unvalidated mode you get from `eager_input_streaming: true` on a tool), your client has already received the fragments written up to that point, and joined together they form incomplete JSON. A long array of poem lines, for example, might end without its closing bracket.

Guard the parse and look at the stop reason. From there, decide whether to retry with a higher `max_tokens` or repair the partial input.